**Briefing: conduct, starting state and existing files in clinical-trial-protocol initialization**

This briefing is for clinical researchers, regulatory affairs professionals and protocol writers who use the clinical-trial-protocol skill from Anthropic's anthropics/healthcare repository. It covers the initialization step, which records the intervention (the device or drug being studied) in `waypoints/intervention_metadata.json`.

**How Claude is told to work.** The skill asks for a friendly, conversational manner while information is being collected, with clarifying questions whenever an answer is incomplete. Required fields must be validated as non-empty. The `intervention_id` has to be filesystem-safe, which means no spaces and no special characters. The JSON should be clean and properly indented, and the terminology should match the intervention, whether it is a device or a drug.

**What a new file says about progress.** A freshly written file carries `created_date` in YYYY-MM-DD format. Its `protocol_status` is "initialized", and its `completed_steps` array has no entries.

**What happens when a file is already there.** If `waypoints/intervention_metadata.json` exists, the skill directs Claude to display the intervention information that it holds and then put this question to the user:

```
Intervention metadata already exists. Do you want to: (a) Continue with existing intervention, (b) Create new intervention, (c) Update existing metadata?
```

Claude is then to proceed according to the answer.

**Limit on the output.** The skill's README states that its protocols are preliminary, do not constitute official FDA or IRB determination or approval, and do not substitute for professional biostatistician review, FDA Pre-Submission meetings or legal review.